**Response shape of List Service Account Workspace Members**

List Service Account Workspace Members (`GET /v1/organizations/workspaces/{workspace_id}/service_accounts` in the Claude API) returns an object with two fields:

- `data`: an array of `ServiceAccountWorkspaceMember` objects.
- `next_page`: a string or null. The string is an opaque cursor for the next page, and null means there are no more results.